**Separating scheduled runs from manual runs**

A Managed Agents deployment (beta, Claude API) gets runs in two ways: its cron schedule fires, or someone creates a session directly against it. An unfiltered call to `GET /v1/deployment_runs` returns both kinds together. To see only cron-fired runs, send the value `schedule`; to see only the hand-started ones, send `manual`. The optional query parameter that takes these values is `trigger_type`.

```bash
curl "https://api.anthropic.com/v1/deployment_runs?trigger_type=schedule" \
    -H 'anthropic-version: 2026-10-21' \
    -H 'anthropic-beta: managed-agents-2026-04-01' \
    -H "Authorization: Bearer $ANTHROPIC_API_KEY"
```